**New gateway sign-ins refused after a network list change**

When Claude Code's `/login` starts rejecting new cloud gateway sign-ins on a machine and reports a problem with the declared network blocks, the managed configuration needs repair. A single bad entry is enough to cause this, and so is a value of the wrong shape, such as a bare string where a list of strings is expected. Sign-ins stay blocked until an administrator fixes `gatewayInternalNetworks`, a key that requires Claude Code v2.1.268 or later.